**My team keeps its specs in Notion. Am I correct that Spec to Implementation is the skill in the Notion plugin for Claude Code that breaks a spec into tasks? And what does Research Documentation do?**

Yes, that is its role. Spec to Implementation takes specifications and turns them into actionable tasks. Research Documentation serves a separate purpose, namely giving structure to research findings. These are two of the four specialized Notion Cookbook skills included in the Notion plugin for Claude Code; the remaining pair is Knowledge Capture, for organizing information, and Meeting Intelligence, for processing meeting notes.